**Must we self-host our authorization endpoint and login page to support Claude sign-up on our connector?**

No, self-hosting isn't required. A vendor can host both your authorization endpoint and your login page. The requirement is control: you must control both of them wherever they run. Separately, you need a homepage on a domain that you can prove you control. So a vendor-hosted setup works for sign-up from a connector as long as the endpoint and login page are under your control and you can prove control of your homepage's domain. Signing in with Claude is in beta, and endpoints and parameters can change.